To justify a sprint ticket, the developer of a novel manuscript feedback service needs a dollar figure for what a smarter retry saves. Manuscripts sit in the cache, and refused requests go to a second model.

Anthropic's pricing example for fallback credit, a Claude Platform beta (header `fallback-credit-2026-07-01`), supplies one in USD. A request reads 100,000 tokens from the cache of Claude Opus 5.5 and is refused. The retry goes to Claude Opus 4.8, where the prompt has the same token count.

- Without the credit token, those tokens are 5-minute cache writes at $6.25 per million: $0.625.
- With the token, they are cache reads at $0.50 per million: $0.05.

These figures cover only the cached tokens, and the rest of the retry is billed as usual. Cache read prices differ by model, so another fallback model needs its own numbers.